**Is reading the code file by file the only way to scope an `anthropic` 1.x upgrade?**

*Solo dev on a medium Python repo that uses `anthropic` 0.x. I was about to open every file and skim for SDK usage. Is there something faster?*

Search instead of skimming. The changes between 0.x and 1.x of the `anthropic` Python SDK leave recognizable signal strings in code, such as `with_raw_response`, `HUMAN_PROMPT` or `compaction_control`. Look for each literal string with ripgrep (`rg`):

```bash
rg -n -F 'with_raw_response'
rg -n -F 'LegacyAPIResponse'
rg -n -F 'completions.create'
rg -n -F 'AnthropicBedrock('
```

Keep virtualenvs, `.git`, build output and vendored code out of the search, since none of them is yours to edit. Save the hits, because that list is your inventory of what the upgrade touches.